**`clientSecretPostTokenEndpointAuth`: what string does it take?**

`clientSecretPostTokenEndpointAuth("...")` takes the OAuth client secret. It is a builder method on `BetaManagedAgentsMcpOAuthRefreshParams`, the Anthropic Java SDK class for the refresh settings of a new MCP OAuth credential in a Claude Managed Agents vault (beta). The same builder holds `clientId` and `tokenEndpoint`, so the client's identity, its secret and the token URL are all set in one chain.

```java
BetaManagedAgentsMcpOAuthRefreshParams.builder()
    .tokenEndpoint("https://slack.com/api/oauth.v2.access")
    .clientId("1234567890.0987654321")
    .scope("channels:read chat:write")
    .refreshToken("xoxe-1-...")
    .clientSecretPostTokenEndpointAuth("abc123...") // client secret
    .build();
```